Six of the seven operations under the SMS tag of the Zoom Phone API use `GET`; they get, list or sync SMS sessions and messages. The seventh sends a message. A developer who wants to send an SMS through Zoom Phone calls `POST /phone/sms/messages`, which the Zoom plugin's endpoint inventory (`skills/rest-api/references/phone.md`) identifies by the operation ID `postSmsMessage`.